**Q: Am I right that the Zoom Video SDK Windows YUV-to-RGB sample writes blue first, despite the buffer being called `rgbBuffer`?**

Yes. The YUV-to-RGB example for the Zoom Video SDK on Windows, in the partner-built Zoom plugin of anthropics/knowledge-work-plugins, stores converted pixels in BGR order, which it labels the Windows format. Each pixel takes three bytes, starting at offset `yIndex * 3`, where `yIndex` is the pixel's position in the Y plane (`y * width + x`). Blue goes first, green second and red third:

```cpp
int rgbIndex = yIndex * 3;
rgbBuffer[rgbIndex + 0] = (unsigned char)B;
rgbBuffer[rgbIndex + 1] = (unsigned char)G;
rgbBuffer[rgbIndex + 2] = (unsigned char)R;
```